**`BetaManagedAgentsSessionMultiagentWorkflows`**

`BetaManagedAgentsSessionMultiagentWorkflows` is a union in the Claude Managed Agents beta Sessions API that says whether the agent can start workflow runs. Its first variant, `BetaManagedAgentsSessionMultiagentWorkflowsEnabled`, has `type: "enabled"` and indicates that the agent can start them. Its second variant, `BetaManagedAgentsMultiagentWorkflowsDisabled`, has `type: "disabled"` and indicates that the agent cannot start workflow runs.

```
BetaManagedAgentsSessionMultiagentWorkflows =
  BetaManagedAgentsSessionMultiagentWorkflowsEnabled
  or BetaManagedAgentsMultiagentWorkflowsDisabled
```